**Q: I assumed a bad `name:` line in a skill's frontmatter would stop the whole skill from loading in Claude Code. Is that what happens?**

It isn't. When Claude Code refuses only a skill's frontmatter `name`, it ignores that field and loads the skill anyway. What you lose is the name itself: the `/` menu doesn't display the `name` value, and typing that value doesn't invoke the skill. The debug log records this case with a line of the form `<name value> is not shown for <skill>`.

A skill fails to load when Claude Code refuses the name the skill goes by, such as its directory name. Both cases trigger the startup notice "skill or command name refused".